"How to Roadmap with Decisions Rather Than Dates," Will Larson's on-demand webinar, covers eliminating most open decisions through rapid prototyping and feature flagging. Its last listed topic is escalating quickly in cases where the tools named earlier don't suffice. Those tools are AI discovery, clear automatable interfaces, rapid prototyping and feature flagging.